# The `ide` MCP server behind the Claude Code CLI in VS Code

When the Claude Code command-line interface (CLI) works together with VS Code, the link between them is a local MCP server named `ide`. The Claude Code VS Code extension runs this server. Because users never configure it, it does not show up in the `/mcp` listing. An organization that allowlists MCP tools through a `PreToolUse` hook still has to account for the tools of the `ide` server in that hook, even though the server is hidden.

The server listens on `127.0.0.1`, on a port picked at random from the range 10000–65535, and that port cannot be configured. Traffic travels over unencrypted `ws://`. Adding TLS would not protect anything further: the socket is loopback-only, and a process able to capture the traffic could also read the auth token from the lock file.

That token is how the CLI proves itself. Every activation of the extension creates a new random token and writes it to a lock file at `~/.claude/ide/<port>.lock` (or in `$CLAUDE_CONFIG_DIR/ide/` when VS Code is started with `CLAUDE_CONFIG_DIR` in its environment). To connect, the CLI must send the token in the `X-Claude-Code-Ide-Authorization` header.

The model sees only two of the server's tools, because the CLI filters out the others before the tool list reaches Claude:

| Tool | Purpose | Read-only |
| - | - | - |
| `mcp__ide__getDiagnostics` | Returns the language-server errors and warnings from VS Code's Problems panel, optionally for one file | Yes |
| `mcp__ide__executeCode` | Runs Python code in the kernel of the active Jupyter notebook, after the user confirms each run | No |